`vscode://anthropic.claude-code/open` is the URL that opens a Claude Code tab in VS Code from outside the editor, for example from a shell alias or a script. The tab appears in the focused VS Code window. If VS Code isn't running, it starts first. On macOS, a script can open the URL like this:

```bash
open "vscode://anthropic.claude-code/open"
```